# How to choose fallback models for a long Claude Code session

A long session that compacts its conversation, runs subagents and uses auto mode puts several demands on a fallback model chain. The chain is the list of backup models, set with `--fallback-model` or the `fallbackModel` setting, that Claude Code turns to when the primary model is overloaded or unavailable. Check each candidate model against these steps.

1. **Compare it with the allowlist.** If an `availableModels` allowlist restricts your models, an entry outside it has no effect. Claude Code removes such entries when it reads the chain.

2. **Compare context windows.** Compaction summarizes the conversation, and it can fail over like other requests. A model with a smaller context window than your primary is passed over for compaction, since part of the conversation would be cut off before the summary was written. Include an entry whose window is at least as large as the primary's. If all of your entries are smaller, a failed compaction displays the original error, and your remedy is to retry.

3. **Include a model that auto mode supports.** Unsupported models are skipped in auto mode, and also in plan mode while the classifier reviews commands.

4. **Consider your subagents.** The chain applies to them as well. A subagent whose request fails over goes through your fallback models in order and continues on the one that accepts, so pick models that you are willing to have finish a subagent's work. Your session's own model stays as it was.

Then save the list in settings as an array, for example:

```json
{
  "fallbackModel": ["claude-sonnet-5", "claude-haiku-5-5"]
}
```